**Q:** I keep seeing the names Sourcegraph and Cody together. What's the relationship? I'm new to this space.

**A:** Sourcegraph is the company and Cody is one of its products. Sourcegraph is a code intelligence company, and it builds tools that let developers search and navigate code across an entire codebase. In 2023 it introduced Cody, an artificial intelligence (AI) coding assistant designed to help developers write and understand code faster. Cody is the subject of Anthropic's customer case study on Sourcegraph, which describes how the assistant used Anthropic's Claude 3 models as the large language models behind its features.